**Q: Our gateway reads MCP headers like `Mcp-Param-Region`. Since the protocol defines them, can we treat what they say as reliable for security checks?**

No. SEP-2243, HTTP Header Standardization for Streamable HTTP Transport, is the Model Context Protocol proposal (created 2026-02-04, status Final) that copies request fields into HTTP headers. It says intermediaries and servers MUST NOT treat header values as trusted input for security-sensitive decisions. The reason is where the values come from: tool call arguments, which an LLM or a malicious client may influence. The rule covers your gateway as well as the MCP server behind it. SEP-2243 is kept as a historical record of the accepted design, so check the current MCP specification for authoritative requirements.